`webhook-id`, `webhook-timestamp` and `webhook-signature` are the three HTTP headers present on every Claude Managed Agents webhook delivery. Each delivery is HMAC-signed, and these headers are what a handler passes along for verification. The wire format does not consist of one `X-Webhook-Signature` header, so verification code written against that name targets the wrong format.